# Design note: one options object, one session, an appended system prompt

The threat-modeling step of the Claude Cookbook vulnerability detection agent (April 22, 2026) rests on three choices in the Python Claude Agent SDK.

**Extend the Claude Code preset.** `ClaudeAgentOptions` accepts a dictionary for `system_prompt` that selects the Claude Code preset system prompt and adds custom text through the `append` key: `{"type": "preset", "preset": "claude_code", "append": "<text>"}`. The recipe appends `ENGAGEMENT_CONTEXT`, a block that records the scope of the security assessment so that every step works under the same documented ground rules.

**Put model, directory, tools and permissions in a single object.** The model is `claude-opus-4-7`, and `TARGET_DIR` is the folder containing the C code under review.

```python
MODEL_NAME = "claude-opus-4-7"

tm_options = ClaudeAgentOptions(
    model=MODEL_NAME,
    cwd=str(TARGET_DIR),
    system_prompt={"type": "preset", "preset": "claude_code", "append": ENGAGEMENT_CONTEXT},
    allowed_tools=["Read", "Write", "Edit"],
    disallowed_tools=["Bash"],
    permission_mode="acceptEdits",
)
```

**Run both turns on one client.** The work has a bootstrap turn, which drafts the threat model from code, and an interview turn, which refines it with the application owner's answers. `ClaudeSDKClient` is opened once with `async with`, and each turn is a `query()` call followed by reading `receive_response()`:

```python
async with ClaudeSDKClient(options=tm_options) as tm_agent:
    await tm_agent.query(BOOTSTRAP_PROMPT)
    async for msg in tm_agent.receive_response():
        print(msg)
    await tm_agent.query(INTERVIEW_PROMPT)
    async for msg in tm_agent.receive_response():
        print(msg)
```

`BOOTSTRAP_PROMPT` and `INTERVIEW_PROMPT` are the strings for the two turns. Sharing the session lets the interview turn see the tool results from the bootstrap, so the source code does not have to be sent twice. The engagement context records that the work is authorized by the code owner, runs in an isolated read-only sandbox, and feeds responsible disclosure; those three claims must remain true for any real target.